One number for all of September needs no summing on the client. Ask the beta Usage and Cost Analytics API on Claude Platform for the date range alone, as this Python SDK call does, and one row covers it:

```python
import anthropic

client = anthropic.Anthropic()

rows = client.beta.organization.analytics.usage.list(
    starting_at="2026-09-01T00:00:00Z",
    ending_at="2026-10-01T00:00:00Z",
)

for row in rows:
    print(row.usage.total_tokens)
```

The call sets no `time_bucket_width` and no grouping. A breakdown, with one row per combination of as many as five dimensions, comes from adding `group_by` (`group_by[]` in a query string).